Telling a modern Model Context Protocol (MCP) server from a legacy one over stdio comes down to three cases in specification 2026-07-28. An unrecognized error or silence past a reasonable timeout marks a legacy server that needs the `initialize` handshake. A modern, per-request-metadata server that lacks the requested version replies with a recognized modern JSON-RPC error, for example `UnsupportedProtocolVersionError`. A modern server can also answer with a `DiscoverResult`. All three are outcomes of one probe request, `server/discover`.